A supermarket chain has Slack workspaces for several regions, and a developer keeps their IDs in a text file that goes stale. She needs a current list of those connected to Claude Tag, which is Claude working as a teammate in Slack.

The Claude Tag API (beta, Claude Enterprise organizations only) returns it. With the Python SDK, the client reads an Enterprise Admin API key from `ANTHROPIC_API_KEY`:

```python
client = anthropic.Anthropic()

workspaces = client.beta.organization.claude_tag.slack_workspaces.list()

# Automatically fetches more pages as needed.
for workspace in workspaces:
    print(f"{workspace.id}: {workspace.slack.workspace_id}")
```

The loop pulls further pages without any paging code. Each item has the type `slack_workspace` and two identifiers. The `id`, such as `slws_011CZkZnWa7xPc3uJfZe5LgT`, belongs to the API. Slack's own ID, such as `T01ABCD2EFG`, appears in `slack.workspace_id`.